**Q: Midway through our AI pilot we found that our data isn't structured for it. The responsible move is to pause until the data is fixed, correct?**

A: Anthropic's Enterprise AI Transformation Guide advises against pausing. It says data quality and availability issues often surface mid-pilot, when teams discover their existing data isn't structured for AI applications, and it recommends pragmatic workarounds instead. One option is to start with better-quality subsets of the data while simultaneously improving broader data practices. Another is to use AI to help clean and structure the problematic data itself.